# Worked example: a three-tier router on AWS and Google Cloud

A writing tool sends short edits to a Haiku model, ordinary drafts to a Sonnet model and long projects to a larger model. Every tier uses mid-conversation system messages, meaning `role: "system"` messages appended to `messages` in the Claude Messages API after a conversation has begun. The tool runs on Claude Platform on AWS and on Claude Models on Google Cloud (Google managed), and the team wants one routing table for both.

**Step 1: the small tiers.** The only Haiku candidate is Claude Haiku 5.5, and the only Sonnet candidates are Claude Sonnet 5.6 and Claude Sonnet 5.5. Those three are also the full Haiku and Sonnet entries for both Microsoft Foundry hosting options and for Amazon Bedrock (bedrock-runtime), the latter through InvokeModel only.

**Step 2: the large tier on Google Cloud.** The Google managed platform lists Claude Fable 5.2, 5.1 and 5, Claude Mythos 5.2, 5.1 and 5, and Claude Opus 5.6, 5.5, 5 and 4.8. With the small tiers, that makes thirteen Messages API models.

**Step 3: the large tier on AWS.** Claude Platform on AWS lists Claude Fable 5.2, 5.1 and 5 and Claude Opus 5.6, 5.5, 5 and 4.8. Adding the two Sonnet models and Claude Haiku 5.5 gives ten, and the ten hold for Managed Agents as well as the Messages API.

**Step 4: intersect.** Any Fable or Opus model named above works on both platforms. The team records display names in plain Python:

```python
TIERS = {
    "short_edit": "Claude Haiku 5.5",
    "draft": "Claude Sonnet 5.5",
    "long_project": "Claude Opus 5.6",
}
```

A Mythos model could fill `long_project` on the Google managed platform, but it would require a separate choice for Claude Platform on AWS.